A lower score that comes from one repetition of one task may be noise and not a regression. When `compare.py` flags a change as worse but also notes that the task moved in a single rep, and that task lies off the changed path with no cause visible in its trace, none of keep, fix or revert is a recommendation Claude can stand behind. The advice is then to ask the person for more reps, presented at the check-in as a paid run with a size and an estimate. This rule belongs to the `single-agent-loop` skill in Anthropic's single-agent-loop-kit repository.